Gainsight (Customer Communities), a Claude marketplace plugin that connects a Gainsight Customer Community to Claude, has four admin tools, meaning tools whose names start with `admin_`. They are `admin_community_structure`, `admin_moderation_overview`, `admin_recognition_overview` and `admin_user_overview`. These four are part of the 13 tools that the plugin's listing names in total.